A staff attorney dreads tracking tools that make her click through every field for a minor development. She asks which details she will be questioned on when she logs an update to a case.

In the litigation-legal plugin of anthropics/claude-for-legal, the `matter-update` skill lists nine fields of the matter's row in `_log.yaml` that an event might change: `status` (has the stage shifted, such as pleadings to fact discovery), `stage` (a substage update), `risk`, `materiality` (new facts might trigger reserve or disclosure), `exposure_range`, `next_deadline`, `outside_counsel`, `internal_owners` (anyone new or removed) and `legal_hold` (refreshed, expanded or released). She will not normally face all nine. The skill tells Claude: "Only prompt for fields likely affected by the event type."